**We used to keep `defaultMode` set to `bypassPermissions` in the repo's settings and it worked. After updating Claude Code it's ignored. Bug?**

That's expected behavior. Before v2.1.257, `bypassPermissions` took effect from any settings file. From that version on, it doesn't take effect as a `permissions.defaultMode` value in project settings (`.claude/settings.json`) or local settings (`.claude/settings.local.json`). The value `auto` doesn't take effect from those two files either.

You have three places to set these modes instead: user settings in `~/.claude/settings.json`, managed settings deployed by your organization, or the `--permission-mode` command line flag, which applies for one session.